**We ramped traffic up hard after a launch and started getting 429s from the Claude API. I remember spikes like this producing 529 overloaded errors. Did something change?**

It did, on August 11, 2025. The Claude API has acceleration limits, and since that date some customers might get 429 (`rate_limit_error`) errors following a sharp increase in API usage because of them. Similar scenarios previously produced 529 (`overloaded_error`) errors, so your memory of the earlier behavior is correct. If your error handling or alerting looks only for 529 to recognize a spike-related failure, update it to account for 429 `rate_limit_error` responses as well.